**Q: Am I right that the product-management plugin's competitive-brief skill wants losses over price kept apart from losses over missing features?**

Yes. In win/loss analysis, the competitive-brief skill in Anthropic's product-management plugin says to distinguish product reasons from non-product reasons. Features and quality count as product reasons. Pricing, brand, relationship and timing count as non-product reasons, so a deal lost on price falls in a different group from a deal lost on a feature.

The skill also asks for competitive win rates, calculated by competitor. A competitive win rate is the percentage of deals involving a given competitor that you win, so each competitor gets its own figure.